Running database migrations under one role and the servers under another adds a recurring upgrade step to self-hosted Claude Managed Agents. New tables have to be accessible to the servers' role, or the servers can't start. At each upgrade, put that role (the one the servers use, not the migration role) in the setting for your platform: `migrate.grantTo` in the server values file on Kubernetes, or `store.migrate_grant_to` in `compose.config.yaml` on Docker Compose.